Grading complex analysis homework, a teaching assistant keeps seeing solutions that attach a label to a function and then cite a theorem. He needs a reliable way to tell whether the citation is legitimate.

Pattern 5, "Outside the hypothesis class", from the verifier patterns file in Anthropic's math-olympiad plugin (claude-plugins-official repository), addresses this. For each example claimed to satisfy a theorem, re-derive the hypotheses from the definition instead of trusting the label. The procedure is to write out the theorem's hypothesis verbatim, check inclusion from scratch for each claimed instance, and watch for near-synonyms such as "bounded" vs "bounded on the line" or "entire" vs "analytic on a domain".

The file's example reads "f is entire of order ≤1, so by Thm 3.1…", but Thm 3.1 needs f analytic in a full disk around 0, and a natural boundary on the imaginary axis blocks that.